**Q: What's the Python call to upload a CSV to Claude's Files API, and what do I do with the result?**

The Claude Cookbook guide "Cost Optimization on the Claude API" (August 9, 2026) uploaded files through the beta namespace of the Anthropic Python SDK. The `file` argument is a tuple of filename, file bytes and media type:

```python
from pathlib import Path
import anthropic

client = anthropic.Anthropic()
LEDGER = Path("assets/claims_ledger.csv")

uploaded = client.beta.files.upload(
    file=(LEDGER.name, LEDGER.read_bytes(), "text/csv"),
)
```

The returned `uploaded.id` is the file ID that later requests refer to. In that guide it went into a content block, `{"type": "container_upload", "file_id": uploaded.id}`, which mounts the CSV into the code execution tool's sandbox so its rows don't have to be pasted into the prompt.